# Worked example: a candle seller and Shopify for Claude

Suppose someone wants to sell handmade candles and has no website. The Shopify plugin's listing in the Claude marketplace claims that Shopify for Claude makes starting, running and growing an online store "as easy as having a conversation." This example lines up the seller's tasks with the plugin's tool names.

**Starting.** The listing says that Shopify's AI store builder turns a small business idea into an ecommerce website. Following its steps, the seller describes what they sell (candles), creates the store, adds products and then sells online.

**Building the catalog.** The plugin's product tools are `create-product`, `get-product`, `update-product`, `search_products` and `bulk-update-product-status`. It also includes `upload-image`. Going by the names, a new candle matches `create-product`, and a later change to it matches `update-product`.

**Running the store.** Once sales begin, seven further tools correspond to daily tasks:

| Task area | Tools |
|---|---|
| Orders | `list-orders`, `get-order` |
| Customers | `list-customers` |
| Inventory | `get-inventory-levels`, `set-inventory` |
| Discounts | `create-discount` |
| Analytics | `run-analytics-query` |

A seller who wonders how many candles remain in stock is in the territory of `get-inventory-levels`, and one planning a sale would look to `create-discount`. A question about how the store has performed falls under `run-analytics-query`.